Selecting an inference geography inside the request body works on exactly three routes to Claude. One is the first-party Claude API, another is Claude Platform on AWS, and the third is Claude Models on Google Cloud (Anthropic managed). Calls made through the OpenAI SDK compatibility endpoint lack the option. On the three supported platforms, with Claude 4.6 or later models, the parameter to send is `inference_geo`.